Nonzero token counts for a declined attempt do not prove that the attempt was charged. Under server-side fallback, the Claude API beta that sends refused requests to another model, such an attempt shows its tokens in `usage.iterations` in both the billed and unbilled cases. For a model that declined before writing anything, the refusal category decides the charge. Find it on the `fallback` block after that attempt, in `trigger.category`.